**Rollout checklist: turning on `auto` for a Claude Managed Agents service in Go, Java, PHP or C#**

`auto` is the permission policy under which the server evaluates each tool call. Work through these items before enabling it.

**☐ The SDK is new enough.** Each typed SDK gained a type for the policy at a specific release:

| SDK | Minimum | Expression |
|---|---|---|
| Go | 1.72.0 | `OfAuto: &anthropic.BetaManagedAgentsAutoPolicyParam{}` in the `PermissionPolicy` union |
| Java | 2.63.0 | `.permissionPolicy(BetaManagedAgentsAutoPolicy.builder().build())` |
| PHP | 0.48.0 | `permissionPolicy: BetaManagedAgentsAutoPolicy::with()` |
| C# | 12.48.0 | `PermissionPolicy = new BetaManagedAgentsAutoPolicy()` |

A service pinned to an older release either upgrades or builds the request with cURL or `ant`.

**☐ The scope is chosen.** On the wire the policy is `{"type": "auto"}`, valid in any place that takes a `permission_policy`. Put it in a toolset's `default_config` to cover all of that toolset's tools, or in a single `configs` entry to cover one. Both placements work on the agent toolset and on an `mcp_toolset`, and a custom tool accepts the policy too.

**☐ The approval path stays in place.** `auto` does not end approvals. A call can pause because the server reached no determination, and the session then behaves exactly as under `always_ask`, the policy that holds calls for approval. The client answers with a `user.tool_confirmation` event.

**☐ The handler works with async tools.** An `always_ask` pause is normally signalled by `session.status_idle` with `stop_reason.type` equal to `requires_action`. With async tools, only the call that asks for confirmation waits, and `session.status_idle` might not come. A handler that relies on that event alone can miss a waiting call, so check tool-use events for an `evaluated_permission` of `"ask"`.

**☐ Tools that need human review keep `always_ask`.** A call judged safe under `auto` runs before anyone sees it.